**Could I save the Zoom authorization code in my database and exchange it later from a background job? It would simplify my callback a lot.**

The token-lifecycle guide in the partner-built Zoom plugin (anthropics/knowledge-work-plugins) advises against it. An authorization code is the temporary code that your app trades for tokens. It is one-time use, becoming invalid after exchange, and it expires after 5 minutes. The guide says to exchange the code immediately upon receiving it, not to cache or store authorization codes, and not to delay the token exchange. What its example callback stores is the result of the exchange, meaning the tokens in the response, through `saveTokens(response.data)`.